**Is there a mental model for writing prompts for Claude?**

*Question:* Who should I picture on the other end when I write a prompt for Claude?

*Answer:* Picture a newly-hired contractor. Anthropic suggests this comparison for prompt design, which is the practice of writing the instructions you give Claude. A contractor on their first day doesn't know you, the job, or your organization, and Claude doesn't have that context either.

As you draft, imagine handing the prompt to such a person. If they would have to ask who the work is for or what the finished result should look like, put those answers in the prompt. You can write it conversationally in English, as long as the instructions are very specific about exactly what you'd like Claude to do.